Deployment shape determines where the cancel call belongs for an SDK-based self-hosted worker in Claude Managed Agents (beta). Sharing a process with a webhook server means leaving the server in control of its signals and canceling the worker in the server's shutdown hook. Standing alone as a process means adding a handler for SIGTERM and SIGINT that cancels it. Either way the job falls to you, since `EnvironmentWorker` comes with no signal handlers.